**Q: With five verifiers voting in math-olympiad, a simple majority of three decides whether the proof stands, right?**

That is not the rule. Step 5 of the math-olympiad skill in anthropics/claude-plugins-official uses asymmetric thresholds: 4 HOLDS verdicts to confirm a proof and 2 HOLE FOUND verdicts to refute it. HOLDS and HOLE FOUND are verdicts returned by verifiers, the agents that attack a proof. Solutions are first ranked by verdict and verifier confidence, and the top one goes to a vote by up to 5 fresh verifier agents. The skill gives its reason for the asymmetry: one flaky verifier shouldn't kill a correct proof, but two independent dissents are a real signal.